# Restricting API providers in Claude Code with `allowedProviders`

An organization can use managed settings, the settings it deploys to its Claude Code users, to name the API providers that sessions may use. The setting is a list called `allowedProviders`. Claude Code refuses a session under that list for either of two reasons: the session's API provider is missing from the list, or the session uses an endpoint that isn't pinned the way the matching entry requires.

The refusal can come at three moments: at startup, before a login, or the next time the session contacts the API. Its first line states what is permitted, for example:

```text
Your organization's managed settings allow Claude Code to use: Anthropic API, Amazon Bedrock.
```

An empty list permits nothing, and the wording changes to say so:

```text
Your organization's managed settings allow Claude Code to use no API provider at all (allowedProviders is an empty list), so it cannot start on this machine.
```

A list in which Claude Code recognizes none of the entries gives the same sentence with a different parenthetical, `(allowedProviders lists only unrecognized entries)`.

The message carries its own recovery instructions for two audiences. A person trying to use Claude Code follows the steps under `To continue:`. A person who administers the settings reads the lines that start with `Admins:`, which name the entry to add to the list or the value to pin.